For a parking-space finder app, a developer is writing a two-step runbook: get a credential, and switch on event recording, so that a script can post administrative changes to the team channel. The draft marks the steps "any order".

The order matters. The script reads the Activity Feed, the Compliance API's record of who did what and when, and the key type for Activity Feed access is a Console Admin API key (`sk-ant-admin01-...`). An organization admin creates it in Claude Console. The key carries the `read:compliance_activities` scope only if it is created while the Compliance API is enabled for the organization. The corrected runbook reads:

1. Confirm that the Compliance API is enabled for the organization.
2. Have an organization admin create the Console Admin API key in Claude Console.

A key made before step 1 lacks the scope.